**`#add_tools` with an `Anthropic::BaseTool` (Anthropic Ruby SDK)**

`#add_tools`, a method of the Anthropic Ruby SDK's beta tool runner that needs `betas: ["inline-tools-2026-09-15"]`, takes one or more of the things that `tools:` holds and sends the whole definition. When the argument is an `Anthropic::BaseTool`, the SDK class for tools with a `call` method, it can be called from the request that carries its definition. It replaces a tool of the same name straight away, so a call that the model already made in the message you are handling runs the new tool.

```ruby
runner.add_tools(FindFreeSlots.new) # FindFreeSlots < Anthropic::BaseTool
```